The owner of a small design studio keeps the client handbook current, wants one screen that shows project status, and rebuilds the same report every Monday. He wonders whether Claude can produce these things where his staff will see them.

With the Type plugin from the Claude marketplace, it can, according to the plugin's listing. Type is a shared workspace where teams build on each other's AI work, and the listing names three kinds of output: creating and updating shared documents, building apps and dashboards, and setting up recurring workflows. All of them live in the user's Type workspace. The handbook corresponds to a shared document that can be updated, the status screen to a dashboard, and the Monday report to a recurring workflow.